# Following One Request Through a PDF Agent Skill

An Agent Skill is a directory whose `SKILL.md` file holds metadata and instructions for Claude, sometimes with extra files beside it. This trace follows the message "Please fill out this PDF form" through Anthropic's example PDF Skill.

**Stage 1: selection.** There may be 100+ Skills available, and Claude chooses among them using each Skill's one `description` field. The PDF Processing description reads:

```yaml
description: Extract text and tables from PDF files, fill forms, merge documents. Use when working with PDF files or when the user mentions PDFs, forms, or document extraction.
```

The final clause keys on what the user mentions, and this user named both a PDF and a form. Everything in `SKILL.md` beyond the description is implementation detail.

**Stage 2: routing.** The overview in `pdf/SKILL.md` names two bundled files by relative path and says when each one is wanted. It sends Claude to `./reference.md` for advanced features and detailed examples, and to `./forms.md` when a PDF form has to be filled out. Those paths mean `pdf/reference.md` and `pdf/forms.md`. Bundled files load only when needed, and this request calls for the forms file.

**Stage 3: a check.** The first instruction in `forms.md` is to find out whether the PDF has fillable fields, by running a script from that file's directory:

```bash
python scripts/check_fillable_fields <file.pdf>
```

**Stage 4: a branch.** The result decides whether Claude continues under "Fillable fields" or "Non-fillable fields". The fillable route calls for this command:

```bash
python scripts/extract_form_field_info.py <input.pdf> <fields.json>
```